A contractor automating reports for an accounting firm has the browser sign-in working, and his app now holds a short code from the redirect. He tried sending that code to the remote Model Context Protocol (MCP) server as if it were a pass.

The code is only an intermediate step in MCP's OAuth flow for HTTP-based transports. After validating `iss` against the issuer it recorded earlier, the MCP client sends three things to the authorization server's `token_endpoint`, such as `https://auth.your-server.com/token`:

- the authorization code
- the PKCE verifier that goes with the `code_challenge` sent earlier
- the same `resource` value used in the authorization request, which is the MCP server's URL

The authorization server returns an access token for that MCP server, and the client repeats its MCP request with the token. A refresh token is the authorization server's choice, so his app can't count on receiving one.